**`x-api-key` as an alternative to Bearer authentication**

The `x-api-key` header carries the API key on requests to Claude Managed Agents (beta) endpoints. It is one of two accepted forms:

```
x-api-key: <key>
```

```
Authorization: Bearer <key>
```

A caller writing raw HTTP can choose either one. Anthropic SDK releases that send `anthropic-version: 2026-10-21` choose the second. Whichever form holds the key, the request still needs an `anthropic-version` header and, on Managed Agents endpoints, an `anthropic-beta` header.